**The `--auth` and `--beta` flags for `wag` credentials in `ant`**

`--auth` and `--beta` are the two `ant` CLI flags to get right when creating a `wag` credential for workload authorization grants (beta) in self-hosted Claude Managed Agents. `--auth` carries the `auth` value, since some `ant` releases drop `scope` from standard input without reporting an error. `--beta` replaces the default beta, so it lists both names.

```bash
ant beta:vaults:credentials create \
  --vault-id vlt_011CZkZDLs7fYzm3hXhGLUvx \
  --display-name Tickets \
  --beta managed-agents-2026-04-01,self-hosted-2026-12-01 \
  --auth '{type: wag, mcp_server_url: "https://mcp.example.com/tickets", scope: "tickets:read"}'
```